Forty pasted transcripts fill the draft write-up for a Claude-powered tool that turns retail analysts' questions into SQL queries. The engineer wanted the markdown file to stand on its own, so the actual result now sits somewhere beneath pages of model output.

In the hill-climbing workflow for Claude apps (`/claude-api hillclimb`), the closing text report is meant to be short. It goes in the PR description if a PR is wanted, or in a markdown file otherwise, and it is a companion to `report.html`, not a replacement. For transcripts (full viewer), trace files (lite version) and per-case detail, it points to `report.html` rather than duplicating them inline.

The text report keeps the summary material: the baseline-to-winner test score headline with confidence intervals, a per-round table, and the applied changes, each tagged `[REQUIRED]` or `[TUNE]`. The forty transcripts come out, and a link goes in.